A game studio's level-script assistant saves a copy called `level.lua.bak` before every change Claude makes. Each new edit overwrites the previous copy, and the copy step throws an exception whenever the file is brand new.

For applications implementing the Claude API text editor tool (`str_replace_based_edit_tool`), which lets Claude view and edit files, this Python helper handles both cases:

```python
import os
import shutil
import uuid

def backup_file(file_path, backup_dir):
    """Create a backup of a file before editing."""
    # Keep backup_dir outside the directories that Claude can edit
    backup_name = f"{uuid.uuid4()}-{os.path.basename(file_path)}"
    if os.path.exists(file_path):
        return shutil.copy(file_path, os.path.join(backup_dir, backup_name))
    return None
```

The name joins a fresh `uuid.uuid4()` value to the file's base name, which makes every backup unique. If `os.path.exists(file_path)` is true, the function copies the file into `backup_dir` and returns the result of `shutil.copy`. When there is no file to copy, it returns `None`.